**Q: How does the employment-legal plugin support an internal investigation from opening it to reporting out?**

Anthropic's Employment Counsel Plugin, in the anthropics/claude-for-legal repository, has five internal investigation skills, each invoked with the `/employment-legal:` prefix:

- `/employment-legal:investigation-open` opens a new internal investigation matter.
- `/employment-legal:investigation-add` adds documents, interview notes or observations to an open investigation.
- `/employment-legal:investigation-query` lets you ask questions against an open investigation log.
- `/employment-legal:investigation-memo` drafts or updates the privileged investigation memo.
- `/employment-legal:investigation-summary` drafts a summary for a specific audience, working from the investigation memo.

The memo and the summary are separate products. The summary skill draws on the memo and tailors the result to its intended readers.